**Wrong port, wrong host name, expired certificate or missing trust**

Four conditions need confirming when TLS between a Claude Code runner and the self-hosted Agent Proxy breaks down. The runner has to be pointed at the proxy's TLS port. The certificate it receives must carry the host from the proxy's address and must not have expired; that certificate is either `tls.crt`, which the proxy's listener uses, or the one on a TLS terminator. Both CAs (certificate authorities) also have to be trusted on the runner. The runner's message gives this reason as a certificate or TLS handshake failure.